`poll_subscription_ttl` sets the poll lease window in the example Python server SDK of SEP-3415 (MCP Events Extension, non-normative guidance, created 2026-10-05). A poll subscription whose lease expires without a renewing poll triggers `on_unsubscribe`. The window SHOULD default to a small multiple of the server's typical `nextPollMs`, so that a well-behaved client never lapses between polls.

```python
server = MCPServer(
    poll_subscription_ttl=timedelta(minutes=5),
)
```